**How long a paused run can wait in Claude Managed Agents**

Time spent paused counts against a workflow run's lifetime. Suppose an agent in the Claude Managed Agents beta started a run (the background execution of its multi-agent program), and the run paused after the client interrupted the session. If nobody continues or stops it, the one way for it to finish unaided is for the lifetime to run out, which can happen without the run ever resuming. The run then ends with `timeout_error`. An earlier interrupt doesn't suppress the notice: the event reporting the end is still `workflow_run.status_ended`.